**Same status code, different use of earlier reasoning**

Two Claude API conversations can both change models, both get a 200 response, and still differ in what the new model sees. One that moves from Claude Fable 5 to Claude Fable 5.1 has its earlier `thinking` blocks read. One that moves from Claude Fable 5.1 to Claude Fable 5 loses the Claude Fable 5.1 reasoning for that request, because the older model cannot read it. As of 2026-09-03 success is common to both, and the factor that separates them is the direction of the model switch.